**I know naming a specific tool is out on Claude Sonnet 5.6, but type `any` just means "use some tool." That still works, right?**

It doesn't. Both types fail with a 400 error, on the token counting endpoint as well:

```text
tool_choice: type "tool" and "any" are not supported for this model.
```

If your code comes from Claude Sonnet 5, Sonnet 4.6, Sonnet 4.5, Sonnet 4, Haiku 5.5 or Haiku 4.5, set `tool_choice` to `{"type": "auto"}` and explain in the prompt when to use the tool. With `auto`, Claude Sonnet 5.6 can reply without calling any tool, so add a code path for that outcome. The parameter is `toolChoice` in the Java and PHP SDKs and `ToolChoice` in C# and Go.